**What is `/build-zoom-rest-api-app` in the Zoom plugin, and when would I use it?**

It is a reference skill for the Zoom REST API. It lives at `skills/rest-api/SKILL.md` in the partner-built Zoom plugin of Anthropic's knowledge-work-plugins GitHub repository, and its name in the frontmatter is `build-zoom-rest-api-app`. The skill is meant for the stage after you have already chosen an API-based workflow for your Zoom integration. At that point it covers five needs: selecting endpoints, following resource-management patterns, meeting OAuth requirements, staying aware of rate limits, and debugging API errors.